**Handling an error code nobody planned for**

Priya maintains a Python service that watches Claude Managed Agents sessions for a travel company. Her handler raises an exception for any error code missing from her list, and she worries a new code will take the service down.

The `session.error` events from the Claude API's beta List Events endpoint (`GET /v1/sessions/{session_id}/events`) allow for this. The `unknown_error` type is the fallback variant, used when an unknown or unexpected error occurs during session execution. A client that doesn't recognize a new error code can match on `retry_status` (what to do next) and `message` (a human-readable description) alone. Her default branch becomes:

```python
err = event["error"]
status = err["retry_status"]["type"]  # retrying, exhausted or terminal
print(status, err["message"])
```

She then acts on `status` whether or not she knows `err["type"]`.